**Good test cases, but may they be committed?**

Inputs pulled from a Claude-powered app's production transcripts or logs can be excellent test material, and agreeing that they are representative still leaves one matter open. The cases will sit in the application's repository, so the owner is asked whether they are comfortable with these particular ones being kept there. For eval sets sourced from production data, that repository question belongs to the input approval step.